Claude has told Beatriz, a graduate student in immunology, that her new editing skill is made. She hasn't seen what it contains, and she doesn't want to rely on instructions she has never read.

A skill is a set of written instructions that Claude opens when a job matches it, so Beatriz can simply ask to look at those instructions. In the same chat where the skill was created, she sends:

```
Show me a diagram of the skill where I can see the instructions written as markdown.
```

With the wording in front of her, she can compare it with the rules she agreed to earlier. She then gives Claude any feedback that would improve the skill. In Claude Academy's AI Fluency for Scientists course (beta), this review comes after making the skill and before testing it in a new chat.